**Nightly cron job that talks to a Managed Agents session: which `ant` commands?**

*By hand I use `ant beta:sessions connect` and like it. Can cron run the same thing?*

Not in its terminal form. That view of `ant beta:sessions connect` needs an interactive terminal, and `--web` is the only mode of the command that runs without one. Scripts use two other subcommands: `ant beta:sessions:events send` to post events to the session, and `ant beta:sessions:events stream` to read events as they are emitted.

```sh
ant beta:sessions:events send --session-id "$SID" \
  --event '{type: user.message, content: [{type: text, text: "Summarize the repo README"}]}'
```

Order matters in the script. The stream delivers only events emitted after it opens, so start `ant beta:sessions:events stream --session-id "$SID"` before the send, or early events can be missed.